**List Bundle Credentials with curl**

List Bundle Credentials, a beta Claude Tag endpoint of the Claude API, can be called from a shell with curl. The command below reads the Bundle's identifier from `$BUNDLE_ID` and sends the API key from `$ANTHROPIC_API_KEY` as a bearer token in the `Authorization` header. It also sets the version and beta headers.

```bash
curl https://api.anthropic.com/v1/organizations/claude_tag/bundles/$BUNDLE_ID/credentials \
    -H 'anthropic-version: 2026-10-21' \
    -H 'anthropic-beta: experimental-claude-tag-2026-10-21' \
    -H "Authorization: Bearer $ANTHROPIC_API_KEY"
```